`anthropic::transport::mock::MockHttpClient` is the full path of the Anthropic Rust SDK's mock client. You queue responses on it and then check the requests that it recorded. It comes with the `test-util` Cargo feature (an optional part of this beta crate):

```bash
cargo add anthropic --features test-util
```

```rust
use anthropic::{transport::mock::MockHttpClient, types::messages::Message};

let api = MockHttpClient::new();
api.push_message(Message::mock("Hi!"));
```

From there, `api.client()` gives the client that your code under test calls, and `api.last_request()` returns the most recent recorded request.